Can Claude get its access to a service back after someone removes the wrong credential? Only by having the credential added anew, with a secret supplied from your own copy, for example the one in your secrets manager. There is no undo. Confirm that such a copy exists before you delete a credential from a Claude Tag Bundle, the holder of secrets that Claude uses from Slack. This applies to the Claude Tag API, in beta for Claude Enterprise organizations only.